An agent in a self-hosted managed-agent session needs its memories on disk before it starts calling tools. In the docker-memory demo of anthropics/claude-quickstarts, that ordering is fixed: the memory store is fetched first, and only then do tools execute. The mounted folder is deleted again at teardown, while the server keeps the memories, which is why the demo's containers are disposable. Both the initial download and the final cleanup are the work of the Python SDK's `EnvironmentWorker`.